The Zoom plugin's Zoom Phone preflight runbook lists three items under its sixth step, "Confirm Security Controls." First, `postMessage` handling for Smart Embed, the integration surface loaded through an iframe/script, enforces a trusted origin. Second, webhook signatures are validated with the secret token. Third, OAuth secrets are kept server-side only. The runbook belongs to the partner-built Zoom plugin in Anthropic's knowledge-work-plugins repository and is meant for use before deep debugging.